Sensitive memories in a Claude Team or Enterprise organization are entries on subjects such as health, religious beliefs or politics, saved only after a member opts in to sensitive topics in memory. From then on the member controls them: they can view and delete individual entries, or turn sensitive topics off to stop saving new ones. Owners can't view or edit a user's individual memories.